Every request from a crossword-clue generator began failing with a 400 error on Friday afternoon. The app had moved to Claude Opus 5.6 earlier, and its author, unhappy with a few clues, pasted the old fixed reasoning allowance back into the Python request:

```python
thinking={"type": "enabled", "budget_tokens": 10000},
```

That line is extended thinking, and Claude 4.7 and later models, Claude Opus 5.6 among them, reject `thinking.type` `"enabled"`. No value of `budget_tokens` brings a fixed budget back on these models. The Claude API setting that fits is adaptive thinking, where Claude thinks when the request calls for it and an effort level controls the depth:

```python
thinking={"type": "adaptive"},
output_config={"effort": "high"},
```

To improve the clues, the author should start from the effort level recommended for the model and compare levels on the app's own evaluations. The old budget number shouldn't be translated into a level.